Serialized fiction is the business of a small web-novel platform, and its editors want a whole story arc drafted in one response rather than stitched from fragments. Nobody needs the text immediately, so the Go backend already submits the prompts asynchronously. The obstacle is the ceiling on output length.

On the Message Batches API, the `output-300k-2026-03-24` beta raises the cap on `max_tokens`, the request's output limit, to 300,000. The model choice decides whether it helps. The beta applies only on supported models, and neither Claude Opus 5.6 nor Claude Sonnet 5.6 is one of them. A pipeline on either model has to move to a supported model to get the higher cap.

In the Claude Go SDK, the batch goes through `client.Beta.Messages.Batches`, with this field in `BetaMessageBatchNewParams`:

```go
Betas: []anthropic.AnthropicBeta{"output-300k-2026-03-24"},
```